"Choose the right model for the job" is one of the design practices in Anthropic's guide "Building effective AI agents." It describes model selection as a balance of three factors: capabilities, speed and cost. Building multi-agent coding frameworks or doing complex financial analysis calls for the most capable model available. For processing thousands of straightforward customer support tickets or extracting data from forms, the guide says that a lighter, faster model does the job just as well at a fraction of the cost.